Omar wrote a terminal text adventure in Python with Claude as the narrator. The request streams, yet the screen sits empty for a moment and then shows a clump of narration at once, which spoils the effect of a tale being told live.

For streamed output from the Claude API, the practice is to always flush what is printed. Adding `flush=True` to the `print` call makes tokens show immediately. Omar's loop reads `stream.text_stream`, the iterator of text pieces exposed by the Python SDK's `client.messages.stream()` helper, so the change is one argument:

```python
with client.messages.stream(
    model="claude-opus-5-6",
    max_tokens=64000,
    messages=[{"role": "user", "content": "Narrate the cave entrance"}]
) as stream:
    for text in stream.text_stream:
        print(text, end="", flush=True)
```

The `end=""` argument keeps the pieces running together without an added newline after each one.